# Questions and answers: prompt-cache costs in the beta Claude Messages API

**How can I learn why a request diverged from the prompt cache of an earlier one?**
Use the optional `diagnostics` body parameter of `POST /v1/messages`. Supply `previous_message_id`, and the response includes `diagnostics.cache_miss_reason`, which explains any prompt-cache divergence from that prior request.

```json
{"diagnostics": {"previous_message_id": "<id-of-earlier-message>"}}
```

**My request was refused. Can a retry on another model get credit for the warm cache?**
Yes, if the refusal's `stop_details` returned a `fallback_credit_token`. Pass it in the retry's `fallback_credit_token` parameter, and the cache-creation tokens for the prefix that was warm on the refused model are billed at the cache-read rate.

**What has to match?**
The organization, the workspace, the platform and the request body must be the same, the model must be an eligible fallback model, and the retry must come within 5 minutes of the refusal. A mismatch is a 400 in the default `strict` mode. The body may be extended by one appended `assistant` message carrying the partial response, except on requests with `output_format` set or forced `tool_choice`.

**Does that appended message fail on a model that disallows prefill?**
No. Prefill means ending `messages` with an `assistant` turn for the model to continue. When the appended-assistant form is used on a model that otherwise disallows it, the token authorizes that single prefill.

**Should I send the token as a string or an object?**
A bare string works without the object form's header. The object has `token` (1 to 2048 characters) and an optional `mode`, and it requires `anthropic-beta: fallback-credit-2026-07-01`; without the header, only the string is accepted. An object with no `mode` is equivalent to the string, since both select `strict`.